Suppose a scheduled check of a user profile finds `programs.efs.status` set to `rejected`. The platform that offers Anthropic's Enterprise Frontier Safeguards (EFS) to that company then moves the company's traffic off EFS, because Anthropic can refuse an unapproved customer's requests in a workspace with EFS on. A customer who gets zero data retention (ZDR) instead of EFS follows the rules for stopping ZDR. Moving traffic is one of three actions, alongside removing the eligibility mark and deleting the user profile, that come under ending EFS for a customer.